**Taking a departed contractor out of the organization**

Priya manages IT for a small design agency. A freelance illustrator finished her contract on Friday, and Priya wants the offboarding script to drop her from the company's Anthropic organization instead of relying on a sticky note.

The Claude API has an endpoint for this job among its beta organization endpoints: Remove User, which removes a member from the organization. Priya's script sends an HTTP `DELETE` request to a path that ends in the member's ID:

```
DELETE /v1/organizations/users/{user_id}
```

Against the API host, the call looks like this:

```bash
curl https://api.anthropic.com/v1/organizations/users/$USER_ID \
    -X DELETE \
    -H 'anthropic-version: 2026-10-21' \
    -H "Authorization: Bearer $ANTHROPIC_API_KEY"
```

A `200` response whose `type` is `"user_deleted"` reports that the illustrator was removed.